**Reading an organization's security controls through the API**

To see how an organization's security controls stand right now, a program can ask the Claude Compliance API for a fresh evaluation. Results are computed when the request arrives, and any attestation that the endpoint returns is attached to its control. The caller puts the organization's UUID in the path:

```
GET /v1/compliance/organizations/{organization_id}/security_posture
```

The object that comes back carries the fixed value `"type": "security_posture"`, which names this kind of response.